At a solar-farm operator, workloads prove who they are with tokens issued through SPIFFE. The engineer connecting a panel-telemetry server to Claude wants the installer to authenticate with one of those tokens too.

With programmatic access, the Anthropic Helm chart for MCP tunnels on Claude Platform (research preview) runs a setup component that authenticates through Workload Identity Federation. Its default credential is a Kubernetes ServiceAccount token projected by the chart. An OIDC token from another identity provider, such as SPIFFE, Vault, or a cloud-SDK sidecar, can take its place:

1. Mount the token using `setup.extraVolumes` and `setup.extraVolumeMounts`.
2. Set `api.wif.tokenFile` to the mount path.

```yaml
api:
  wif:
    tokenFile: /var/run/solar-identity/token   # example path
```

The chart copies that path into the `ANTHROPIC_IDENTITY_TOKEN_FILE` environment variable, which tells the setup component where to read the token.